Some questions sent to a homebrewing helper are trivial and others need real calculation, so its developer wants the model to choose how deeply to reason. Calling Claude with the OpenAI SDK, he first sets `reasoning_effort`, which changes nothing. He then sends `thinking` as `{"type": "adaptive"}` and gets a 400 error.

Both results are expected in Anthropic's OpenAI SDK compatibility layer, the part of the Claude API that accepts OpenAI-style requests. It ignores `reasoning_effort` and refuses the `adaptive` type. Adaptive thinking can still come about indirectly. When a model rejects `enabled` in the native Claude API, the layer converts `{"type": "enabled", "budget_tokens": N}` into adaptive thinking for that model. On such models `budget_tokens` has no effect, yet the request must include it. For Claude 5 and later models and Claude Mythos Preview, the developer omits `thinking` entirely, since it is on by default.